`anthropic-beta: ce-plugins-2026-09-01` is an optional header on the Claude API's List Plugins endpoint, `GET /v1/organizations/plugins`. The endpoint accepts it but does not require it. A request that leaves it out must send the `anthropic-version` header, as this one does:

```bash
curl https://api.anthropic.com/v1/organizations/plugins \
    -H 'anthropic-version: 2026-10-21' \
    -H "Authorization: Bearer $ANTHROPIC_API_KEY"
```

The Plugins API works for Claude Enterprise organizations only, not for Claude Platform (Claude Console) organizations or organizations with HIPAA readiness enabled.